**Stuck on `503` `registration_pending` after creating a plugin. How do I recover?**

Continue with the plugin that already exists. In the Claude Enterprise Plugins API, this response from `POST /v1/organizations/plugins` says the plugin was created but its registration did not finish. Don't send the create request again. Read `details.plugin_id` from the error, then upload the identical files as a new version of that plugin. Versions are uploaded with `POST /v1/organizations/plugins/{plugin_id}/versions`, using an Enterprise Admin API key with the `write:plugins` scope. If you have a generic wrapper that retries every `503`, exempt this error code. Keep in mind too that the SDK can resend failed uploads on its own.